Anthropic's "The founder's playbook: Building an AI-native startup" says AI-native startups are transforming what it means to be a founder, and it gives an example for each of two kinds of founder. Someone with no engineering background can now build production software that brings their idea to life. A technically adept founder with little business knowledge can easily produce a go-to-market strategy, a financial model and a highly polished pitch deck.